**`400 Bad Request` or a failed opening `GET` from a new MCP server**

When an older Model Context Protocol (MCP) client contacts an HTTP server that supports only revision `2026-07-28` or later, the point of failure depends on the transport. On the deprecated HTTP+SSE transport, the client's opening `GET` is what fails. Otherwise the request goes out without the headers the server requires, and server validation returns `400 Bad Request`. Both symptoms belong to the same pairing: a legacy client (`2025-11-25` or earlier, `initialize` handshake) with a modern-only server.